**Q: It seems unfair that bigger companies get a smaller Claude Code token allowance per person. Won't each of our engineers be throttled at that lower number?**

They won't, because the per-person figure is not a cap on any individual. For Claude Code through a Claude Console organization, rate limits are applied to the organization, so a developer can temporarily use more than their calculated share while colleagues are idle.

The recommended tokens per minute (TPM) per user shrinks with team size, from 200k-300k for 1-5 users to 10k-15k for 500+ users, for a practical reason: in larger organizations, fewer of the users tend to be running Claude Code at the same time.